**Archived workspaces in a telemetry destination's list**

An archived workspace that is on a telemetry destination's workspace list still shows up when that list is read through the Claude API. Seeing a workspace in the results is not proof that it is unarchived. The call that behaves this way is `GET /v1/organizations/telemetry_destinations/{destination_id}/workspaces`, the beta organization endpoint named List Telemetry Destination Workspaces, whose output covers archived workspaces along with the rest.